Between the JavaScript-facing layers of the Zoom Meeting SDK for React Native and Zoom's own native SDKs (MobileRTC for iOS, ZoomSDK for Android) sits a native module layer whose language differs by platform. Its iOS code is Objective-C, while its Android code is Java. The partner-built Zoom plugin's architecture notes, published in anthropics/knowledge-work-plugins, give the name of this native module as `RNZoomSDK`.